**GoDaddy plugin for Claude: which tools deal with domain names?**

Two of them. The GoDaddy plugin in the Claude marketplace lists `check_domain_availability` and `suggest_domains` as its domain tools. As the names indicate, the first checks whether a domain is available and the second proposes domains. They match what the listing says about new users, who can start with a business idea and see available domains without needing an account. The other listed tools concern carts, mailboxes and the GoDaddy store.